**Where did these `thinking` blocks come from? I never asked Claude Haiku 5.5 for them**

*New to this. My tool loop sends no `thinking` field. Should I strip the blocks out before returning tool results?*

Keep them. Claude Haiku 5.5 has adaptive thinking on by default, including for requests that never mention `thinking`, so a response can open with thinking blocks. Two habits handle this. First, choose content blocks by their `type` field, because position no longer tells you which block is the answer. Second, pass `thinking` blocks back unmodified when you send tool results. If you want no thinking at all from Claude Haiku 5.5, turn it off explicitly:

```json
"thinking": { "type": "disabled" }
```